While tidying the configuration of a wedding-planning marketplace's vendor-matching agent, a reviewer spots a line that translates a model name into the very same name. It looks like a copy-paste slip, and she proposes deleting it.

The line should stay. The marketplace runs a self-hosted Claude Managed Agents server with `inference.provider` set to `foundry` (Microsoft Foundry), and the model is newer than the server's release. Agents name models by Claude API IDs, such as `claude-opus-5-6`, and the server translates each ID for the provider. Under `foundry`, and equally under `vertex` (Claude Models on Google Cloud (Google managed)), a newer model has to be added to `model_id_overrides`. When the account uses the Claude API ID itself, the entry maps that ID to the identical ID.

Adding or editing the entry is a settings change, so the servers need a restart afterward.